# How to emit fields across a Claude for Manufacturing contract

These steps apply to a producing skill in the Claude for Manufacturing plugin (anthropics/claude-plugins-official on GitHub). A handoff contract, kept under `shared/contracts/`, defines the shape that one skill emits and another reads.

1. **Write identifiers twice.** If a field holds one of the six join keys, include both the normalized key and the source system's verbatim value. One form alone is never enough: the normalized key does the joining, and the verbatim value is the one that a plant person recognizes and searches for. The join-key ladder is in `skills/data-consolidate/reference/join-keys.md`.

2. **Keep the two kinds of work order apart.** Production work orders and maintenance work orders get separate fields with separate names. The two systems share a word, but the records are different.

3. **Attach a zone to every timestamp.** A naive timestamp, one with no time zone, may not cross a contract boundary. When reading a naive source, resolve the value first against the source clock declarations in the `## Plant context` block. If that fails, emit the field as unresolved and do not assume a zone. Time handling is defined in `skills/onboarding/reference/time-config.md`.

4. **Check what each field declares for its absence.** The contract assigns every field one of three behaviors. With Required, the consumer blocks and names both the missing field and the skill that should supply it. With Degrades, the consumer goes ahead and states the limit in words in its output. With Optional, the field is genuinely additive and its absence needs no comment. "Guess" and "default silently" are not permitted, and under `absent-is-not-zero.md` a missing field is never read as a zero, an empty list or a clean result.